No access to the conversation, no access to the tool executor, no writes, no presentation, and no nested delegation: these limits apply to any delegate, meaning a second model call, in the reference commerce agents of anthropics/commerce-agents. What the delegate does get is a brief plus the handles held in `DelegationContext`, and what it hands back is exactly one result that is checked against `result_model`. The shape that carries this contract is `DelegateExtension`, from `commerce_common/delegation.py`.